# Script, Asset or Reference: How plugin-dev Compares Skill Resources

Step 2 of the Skill Creation Process, defined by the skill-development skill in the plugin-dev plugin (anthropics/claude-plugins-official), turns concrete usage examples into a list of reusable resources. For each example, the author considers how to carry it out from scratch and then identifies what would help when running that workflow repeatedly. There are three kinds of resource: scripts (executable code), references (documentation loaded into context as needed) and assets (files used in the output).

The skill-development skill illustrates the analysis with these cases:

| Example skill | What recurs | Resource to store |
|---|---|---|
| `pdf-editor` | The same PDF rotation code is rewritten each time | `scripts/rotate_pdf.py` |
| `frontend-webapp-builder` | The same boilerplate HTML/React is needed each time | `assets/hello-world/` |
| `big-query` | Table schemas and relationships are rediscovered each time | `references/schema.md` |
| A Claude Code hooks skill | Developers validate hooks.json and test hook scripts | `scripts/validate-hook-schema.sh`, `scripts/test-hook.sh` |

Each of the first three skills yields a single type of resource. The hooks skill yields two types, because it also gets `references/patterns.md` to hold detailed hook patterns that would otherwise bloat SKILL.md, the skill's main instruction file.

Implementation begins with the resources on this list: the `scripts/`, `references/` and `assets/` files. Some of them may require input from the user. A `brand-guidelines` skill, for instance, may need the user to supply brand assets or templates for `assets/`, or documentation for `references/`. The author creates only the directories actually needed (references/, examples/, scripts/) and deletes any example files and directories the skill does not use.